Mei's company has well over a hundred people using Claude Code, yet her daily export always stops at 20 rows. She is reading only the first page. The Claude API's Claude Code Usage Report (response type `BetaClaudeCodeUsageReport`) returns 20 records per page by default, and `limit` can raise that to at most 1000. When more records remain, the response says so:

```json
"has_more": true,
"next_page": "page_MjAyNS0wNS0xNFQwMDowMDowMFo="
```

The `next_page` value is an opaque cursor token, which Mei passes back unchanged as the `page` query parameter:

```bash
curl -G https://api.anthropic.com/v1/organizations/usage_report/claude_code \
    -H 'anthropic-version: 2026-10-21' \
    -H "Authorization: Bearer $ANTHROPIC_API_KEY" \
    -d 'starting_at=2026-07-01' \
    -d 'page=page_MjAyNS0wNS0xNFQwMDowMDowMFo='
```

Her loop repeats this with each new token while `has_more` is true. When no pages are left, `next_page` is null.